**Q: New Claude Enterprise admin here. How do I control which models people use? Is it a single setting for everything?**

Claude Enterprise gives admins two model governance controls, and they cover different products. For chat and Cowork, you set an organization default model from the admin console. For Claude Code, you restrict model selection with `availableModels` in managed settings, the centrally set configuration for Claude Code. The first control sets a default, and the second limits which models can be selected.

Claude Console/API has no native UI for model governance, so Claude Code settings there are pushed to developer machines via MDM or config management.